If a key keeps doing its default job after you reassign it in Claude Code's `~/.claude/keybindings.json`, check the action's spelling. Any default for that key stays active when the binding is skipped for naming an unknown action, a typo of a registered one included. A typo on the key side also breaks things: `ctl+k` written in place of `ctrl+k` gets the entire binding ignored as a misspelled modifier. Running Claude Code with `--debug` reveals the warning for either mistake.